**Checking a zipped plugin marketplace from the command line**

An administrator of a Claude Enterprise organization who has a plugin marketplace directory packed as a `.zip` can test it before it synchronizes into claude.ai. One curl command uploads the file to the Claude API:

```bash
curl https://api.anthropic.com/v1/organizations/plugin_marketplaces/validate_archive \
    -H 'Content-Type: multipart/form-data' \
    -H 'anthropic-version: 2026-10-21' \
    -H "Authorization: Bearer $ANTHROPIC_API_KEY" \
    -F 'archive=@/path/to/archive'
```

This command calls Validate Plugin Marketplace Archive. It accepts an Admin API key scoped `read:plugins` or `write:plugins`, and `read:org_audit` or `read:compliance_org_data` will not do. Claude Console organizations and organizations with HIPAA readiness enabled lack access.